A coding bootcamp's grading assistant runs student submissions in a slow sandbox. The developer wants one step where Claude does nothing except stand by for the sandbox, and has been pleading for that in the system prompt.

Forced tool use can express this directly. With async tools on the Claude Messages API, the sandbox call is answered with `status: "running"`, and the wait tool, declared in `tools`, is what Claude calls when it has nothing to do until a result arrives. The wait tool counts as one of the request's tools, so a `tool_choice` of `tool` can name it.

The same rule affects a `tool_choice` of `any`: it can pick the wait tool, so the app should be ready to answer that call. Forcing works only where the model and the thinking setting allow forced tool use.